"How Warp builds self-improving agents on Claude" is an article by Michael Segner, published on Anthropic's Claude site on August 26, 2026. Its subject is Warp, the AI-powered terminal and agentic development environment that builds on the Claude Platform. The article describes how Warp turned stateless user feedback into a self-improvement loop for its agents, using a framework based on Agent Skills, which are file-based encodings of knowledge that an agent can look up.